**Second `hillclimb` search: Claude Sonnet 5 left as it was**

The second `hillclimb` search that Anthropic ran on tau2-bench retail, on September 6, 2026, adopted no change. This Claude API skill search started from Claude Sonnet 5 at default effort with caching on, at 79.5% and $0.062 USD on the held-out tasks. Its pass-rate floor was 45 of 57 (78.9%) and its cost gate was a 15% saving. `low` effort, two prompt edits, and both together each scored 77.2% and saved 10% to 14%, failing both tests. About 19 evaluation runs and $120 USD went into the search.